The `roles/claude.*` family has three members that grant access to Claude Models on Google Cloud (Anthropic managed):

```text
roles/claude.admin
roles/claude.user
roles/claude.viewer
```

Claude Models on Google Cloud (Google managed) is opened up by Agent Platform IAM roles instead. Although Google Cloud credentials are used for both offerings, you grant access to each one separately.